**Q: I read that agents at Anthropic handled 500 bug fixes on their own. So they get that much independence from day one?**

The number is right, but the independence came later. Anthropic's article "Building effective human-agent teams" reports that engineers have successfully dispatched agents on their team to handle 500 bug fixes independently, and it adds that "things certainly didn't start off that way." The point belongs to Lesson 4, which is to build trust over time. Teams at Anthropic grant agents autonomy in proportion to the reliability those agents have demonstrated, and then expand it deliberately. The article compares this with a new human colleague, whose capabilities take time to assess and with whom working routines take time to develop.